At month end, a bookkeeper for a small coffee roaster has to answer the owner's usual questions: how much money is in the Mollie account, which settlement comes next and where the invoices stand. She also needs to bill a café that buys wholesale. She would like to know whether an AI agent has tools for this side of the business.

The Mollie MCP server, listed as the Mollie plugin in the Claude marketplace, includes tools for balances, settlements and invoices. For balances there are `GetBalance` and `GetBalanceReport`. For settlements there are `GetNextSettlement` and `GetOpenSettlement`. For invoices there are `GetInvoice` and `CreateSalesInvoice`, and the name of the latter fits her wholesale bill. The listing describes the server as turning the Mollie API into a toolkit that AI agents can use for payments, subscriptions and account data, and it names reconciliation among the areas that Mollie covers.